A podcast network's pipeline uploads transcripts, tags the back catalogue in bulk, and has Claude call its episode database from code. A new engineer is drawing the architecture diagram and wants a lifetime beside each piece of stored data.

Three Claude API features are involved, each with its own retention:

- The Files API (`/v1/files`) keeps a file until it is explicitly deleted or reaches its configured expiration.
- Batch processing (`/v1/messages/batches`) retains data for 29 days, because asynchronous work requires storage.
- Programmatic tool calling (`/v1/messages` with the `code_execution` tool) retains data for up to 30 days, because it is built on code execution containers.

None of the three is eligible for zero data retention (Legacy ZDR or the beta EFS ZDR) or for HIPAA readiness. Under those arrangements, the API can't be relied on to block them.